**`phone:read:list_rooms:admin` and `phone:read:list_rooms:master`**

`phone:read:list_rooms:admin` and `phone:read:list_rooms:master` are Zoom Phone granular OAuth scopes that serve two different listing endpoints. According to the granular scopes reference in the Zoom plugin, a partner-built Claude plugin in Anthropic's knowledge-work-plugins repository, they apply to "List Zoom Rooms under Zoom Phone license" and equally to "List Zoom Rooms without Zoom Phone assignment". The two endpoints carry identical scope entries.